The owner of a small translation agency has heard that Claude might help with first drafts. Before asking her freelance developer to build anything, she wants to try a few of her own paragraphs and judge the results herself.

As of July 2, 2024, a reference answer in the Claude Cookbook guide on retrieval augmented generation listed two ways to experiment with Claude: claude.ai and the web Console. She can open either one and try her sample paragraphs there.

That reference answer named only those two. In the guide's recorded evaluation, an answer generated by Claude 3 Haiku added a further method, following the Quickstart guide to make API calls. The Claude 3.5 Sonnet judge marked it incorrect because that method was not in the reference answer. For the agency owner's trial, the two options given are claude.ai and the web Console.